Cross-site request forgery (CSRF) protection in a Zoom App's OAuth flow relies on a random value created before the redirect, for example with `crypto.randomBytes(16).toString('hex')`, and saved in the session. The callback compares it with the incoming query value and only exchanges tokens when they match:

```javascript
if (req.query.state !== req.session.oauthState) {
  return res.status(403).send('Invalid state - possible CSRF attack');
}
```

That value is the OAuth `state` parameter, and the partner-built Zoom plugin's Zoom Apps security guide instructs developers to validate it every time.